"Ask AI to synthesize" is step 3 of the context document exercise in Claude Academy's AI Fluency for K-12 Educators course. It follows the step in which AI interviews the educator. The educator has the AI create a short, reusable context document that leads with core values and then covers role, students and goals. After that, the educator reviews the draft, fixes what is wrong and saves it where they will find it again.